# Decision Guide: Omit, Set or Null a Field When Updating a Claude API Telemetry Destination

The Claude API's beta Update a Telemetry Destination endpoint edits an organization's OpenTelemetry export target. Its body parameters are `display_name`, `endpoint_url`, `headers`, `state`, `traces` and `workspaces`, and a request needs at least one field. For each one there are up to three choices.

**Omit it to keep what is stored.** This holds everywhere but one case. If `endpoint_url` gets a different hostname or port, all registered headers are removed first, even when `headers` is absent, so the new endpoint's headers belong in that same request. Editing only the URL's path preserves them.

**Send a value to change it.** `display_name` takes a human-readable name of 1 to 255 characters. `endpoint_url` takes the base URL of the OTLP/HTTP endpoint, up to 2048 characters, under the rules that apply on create. `traces` is itself partial: the settings included are changed, and the others keep their stored values.

**Send `null` only where it is accepted.**

| Target | `null` accepted? | Effect |
|---|---|---|
| `display_name` | Yes | Clears the name |
| `traces` | Yes | Sets every traces setting to its create default |
| `traces.endpoint_url`, `traces.content_mode`, `traces.max_content_bytes` | Yes | |
| One value inside `headers` | Yes | Removes that header |
| `headers`, `state`, `workspaces`, `endpoint_url` | No | |

As an illustration, this body removes the name, returns all traces settings to their create defaults, and leaves the URL, headers, state and workspace scope untouched:

```json
{"display_name": null, "traces": null}
```